An engineering lead at a logistics firm has a backlog of unrelated document tasks: a workbook to fill, labels with scannable codes, measurements to convert, and files to bundle into an archive. She wants to know whether one Claude plugin covers them all before she asks her team to install several.

The marketplace listing for the DevExpress Office & PDF File API plugin names ten areas that its skills cover: Spreadsheet, Word Processing, legacy PDF, new PDF (CTP), Presentation, Barcode, Unit Conversion, Excel Export, Zip, and AI-Powered Extensions. Her four tasks map to Spreadsheet, Barcode, Unit Conversion and Zip. The listing separates PDF work into a legacy area and a new one, and it marks the new PDF area as CTP. All of these skills are aimed at headless .NET document automation.